When a sales engineer spots something to fix on a slide, or a manager wants a change before a review meeting, neither has to route the request through the rep who asked for the deck. They can edit the slide themselves or write a comment asking Claude to do it. This kind of shared finishing is available for the decks and documents Claude builds from a salesperson's connected tools.